**Why an hour's usage can rise after you read it**

An hourly total for a Claude for Government organization may be higher on a second read than on the first. The cause is timing: a request to Claude isn't counted until it finishes, yet it is attributed to its starting hour. A request that begins in one hour and finishes later is thus added to the earlier hour only afterward. This is the counting rule of the Analytics API, which is in beta and reports an organization's token usage and estimated cost.